**`vaults.create()` and `vaults.credentials.create()` for MCP servers**

`vaults.create()` makes a vault, the container for credentials in Claude Managed Agents, and `vaults.credentials.create()` adds a credential to one. Creating a vault is optional when a suitable one already exists. For MCP authentication, call `vaults.credentials.create()` once per MCP server that the agent config declares. The platform pairs each MCP credential with its server by URL, and it refreshes these credentials automatically.